# How to create a dream with curl on the Claude API

The Dreams API (beta, research preview, so shapes may change without a deprecation period) starts a background job that reads past sessions and produces a reorganized version of a memory store.

**1. Send the request.** Post a JSON body with `inputs` and `model` to `https://api.anthropic.com/v1/dreams`. The `inputs` array needs exactly one `memory_store` entry and exactly one `sessions` entry. Replace the placeholder IDs and `MODEL_ID` with real values, choosing a model that Dreams supports.

```bash
curl https://api.anthropic.com/v1/dreams \
    -H 'Content-Type: application/json' \
    -H 'anthropic-version: 2026-10-21' \
    -H 'anthropic-beta: dreaming-2026-04-21' \
    -H "Authorization: Bearer $ANTHROPIC_API_KEY" \
    -d '{
          "inputs": [
            {"type": "memory_store", "memory_store_id": "memstore_..."},
            {"type": "sessions", "session_ids": ["sesn_..."]}
          ],
          "model": "MODEL_ID"
        }'
```

The API key travels as a bearer token, and the beta header is mandatory for this endpoint.

**2. Read the response.** Success is HTTP 200 with the dream as a JSON object. It has fourteen fields: `type` (always `"dream"`), `id`, the timestamps `created_at`, `ended_at` and `archived_at`, the request settings `inputs`, `instructions`, `model` and `output_behavior`, and the progress fields `status`, `outputs`, `session_id`, `error` and `usage`. Save `id`, which has the form `drm_...`.

**3. Expect an empty result at first.** The response reports `status` as `pending`, meaning the dream hasn't started or read any input. An empty `outputs` array and zeros in every `usage` count are normal here.

**4. Poll for a final status.** The `status` field takes five values. Keep polling while it is `pending` or `running`, and stop when it becomes `completed`, `failed`, or `canceled`.